**How a question travels through the Legora plugin for Claude**

The Legora plugin, found on the Claude marketplace, is described in its listing as a way to bring Legora's legal intelligence into Claude. A person who uses it can raise legal questions and get back grounded answers with citations. The exchange that the listing describes can be followed in four stages.

1. **The plugin is added.** The marketplace page for Legora carries an "Add to Claude" link, which opens in a new tab.

2. **Claude puts a question to Legora.** The listing names exactly one tool, that is, one action the plugin exposes for Claude to call. That tool is `ask_legora`.

3. **Legora replies in text.** What Claude receives is, in the listing's words, "a grounded text answer." It comes with links that lead back to Legora.

4. **The links are there to be followed.** Three purposes are given for them: citations, source review and auditability. A reader can use them to see what the answer cites, to review the sources, and to check the answer against them.

The roles in this sequence are distinct. Claude is the party that asks and receives, while Legora is the party that supplies the answer and the place to which the links point. Anyone wanting to look behind a reply obtained through `ask_legora` would therefore follow those links back to Legora.